Wen joined a research lab whose administrators limit which Claude models staff can run. She copied over her old settings, including the line that picks the model reviewing Claude's unprompted actions. Her work proceeds normally, but the debug log names a model she never chose.

That line is `CLAUDE_CODE_AUTO_MODE_MODEL`, which on Claude Code v2.1.302 or later sets the classifier model that auto mode uses to review actions. When a model policy excludes the model in the variable, the default classifier model checks her actions instead. The default is normally Claude Sonnet 5, with a fallback model if the policy excludes that too.

The fix is to set a full model ID that the policy allows. Wen should first rule out the two earlier causes: `Auto mode server` shown as `Enabled` in `/status`, and an Anthropic-configured classifier model in the debug log.